An email triage tool routes simple mail to one Claude model and tricky mail to another, with identical request settings for both. The developer wants Claude to skip reasoning on easy mail and reason through the rest. One route works, and the other returns a 400 `invalid_request_error` from the Claude API:

```text
adaptive thinking is not supported on this model
```

Adaptive thinking is the mode in which Claude skips thinking on requests that it can answer directly. The error means that the model on the failing route offers only extended thinking, which is deprecated.

The lasting fix is to move that route to a model that has adaptive thinking. Until the move happens, she can use extended thinking there. Reading `capabilities.thinking.types` from the Models API shows which values a candidate model accepts.